**Q: I'm new to the Claude API. Can Claude reach out to my own code or external APIs, or does it only generate text?**

It can, through a Claude Platform feature called tool use. You may know the same idea as function calling. Tool use connects Claude to external tools and APIs by letting it call functions, and those functions come from two places. Some you define yourself, such as a `get_weather` function that wraps your weather lookup. Others Anthropic provides, such as web search. Either kind goes in the `tools` parameter of a Messages API request. Enabling Anthropic's web search, for instance, takes one entry:

```python
tools=[{"type": "web_search_20260209", "name": "web_search"}]
```

For a function of your own, the entry holds a name, a description and an `input_schema` describing the arguments.